**Q: I think I've finished setting up our Linked billing app, but how can I be sure before bringing in a customer?**

Open the OAuth app's page in the Claude Console and look at three things. The page itself should carry no warning that the app can't authenticate. The **Client authentication** tab should display your identity provider, its **Expected audience**, your operator service account (the account that bills customers), and the app's default workspace. The **Permissions** tab should display `billing:attribution` turned on under **Billing**, and also **Offline access** turned on if you chose to get refresh tokens. After your last change, wait a few minutes before linking. Linked billing is in beta on the Claude API.